Sending `2026-10` as the version on a Compliance API call produces a 400 `invalid_request_error` whose message is `anthropic-version: "2026-10" is not a valid version`. The quoted part is an echo of the submitted value, which shows exactly what the server rejected. An empty value triggers this message too. No endpoint of the Claude Platform Compliance API is exempt from the check. The header at fault is `anthropic-version`, and the call needs one of the available API versions there before it is resent.